# Design Note: Prototyping in Claude Design, Building in Claude Code

**Problem.** Our product designers do not write code, yet we want a working interface to evaluate before engineering starts on a new settings screen.

**Decision.** Designers prototype in Claude Design, and the chosen prototype goes to Claude Code to be built.

**Why Claude Design for the prototype.** It accepts a plain-language brief, a sketch or a reference screenshot and returns an interactive UI prototype. The prototype is an artifact, which the designer can edit directly and share with the team. Several variations can be generated quickly and compared while the direction is still open. Changes to layout, copy or interactions need no markup editing: the designer works on the canvas, leaves a comment, or asks Claude. The prototype can also use our design system, so what we hand off matches what engineering will build.

**Where designers open it.** Claude Design works inside any conversation with Claude and in the Artifacts tab. It also has a dedicated space at claude.ai/design.

**Why Claude Code for the build.** A Claude Design prototype can be handed to Claude Code, the agentic coding tool that understands a codebase and executes commands. Given a feature described in plain English, Claude writes the code, runs tests and creates commits. If something breaks, an engineer pastes the error message and Claude analyzes the codebase to find and fix the cause. Engineers new to the settings code can ask how its pieces fit together, and tedious work such as lint fixes, merge conflicts and release notes can be delegated too.

**Division of work.** Design exploration and mockups belong to Claude Design. Software development and git workflows belong to Claude Code.